**Q: What do I get back when the Agent SDK Development Plugin verifies my app? Just a pass or fail?**

You get a full report, and the verdict has three possible values: PASS, PASS WITH WARNINGS or FAIL. Both verifier agents, `agent-sdk-verifier-py` for Python and `agent-sdk-verifier-ts` for TypeScript Claude Agent SDK applications, use the same report contents. Besides the overall status, the report has four parts:

- Critical issues that prevent functionality
- Warnings about suboptimal patterns
- A list of passed checks
- Specific recommendations with SDK documentation references

Warnings do not prevent the application from functioning, but they indicate areas for improvement.